`skillScanningAllowedFingerprints` lets an administrator allow a skill or plugin that skill scanning blocked, in Claude Desktop on third-party (3P) version 20.24353.0 or later. It works when the page of the blocked skill or plugin has the **Copy fingerprint for your admin** button. The administrator reads the files first, then has the user click that button, and adds the copied fingerprint to the key. If an earlier version of the app blocked the skill or plugin, the user must upload it again before these steps.